Opening a text editor, the developer of a knitting-pattern assistant types `mnt`, a few spaces and a path into a system file on her Mac. She wants `/mnt` to exist so that her agent can keep yarn notes between sessions.

For memory stores in self-hosted Claude Managed Agents (beta on the Claude API), the file is `/etc/synthetic.conf`, and its two columns need a tab between them. The line maps the name `mnt` to the directory that holds `memory`, which gives her worker process its `/mnt/memory` path. Her spaced line also starts with `mnt`, so she removes it and uses this command, in which `\t` writes the tab:

```bash
printf 'mnt\tSystem/Volumes/Data/mnt\n' | sudo tee -a /etc/synthetic.conf
```

The command creates the file if it is missing and prints the line it adds. She must run it only once, since each further run appends another copy.